# Pre-flight checklist before sending Compliance API traffic

Work through these checks in order when wiring a service to Anthropic's Compliance API, whose endpoints all share the `/v1/compliance/*` prefix.

1. **Identify how your organization authenticates.**
   - With a Compliance Access Key or an Admin API key, the host is `https://api.anthropic.com` and the key goes in the `x-api-key` header.
   - On Claude Models on Google Cloud (Anthropic managed), there is no such key to create. Activity Feed reads and Safety Cases API calls use the platform's credentials together with its base URL, minus the workspace.
   - On Claude Platform on AWS, these keys are likewise not created. The platform's base URL and credentials handle Activity Feed reads and Safety Cases API calls.

2. **Attach `anthropic-version` to every request**, for example `2026-10-21`. An empty or unavailable value draws a 400 `invalid_request_error` from any endpoint. Leaving the header out is inconsistent: some endpoints reject the request with that error, while others treat it as version `2023-06-01`.

3. **Map the fields you will store from Activity Feed events.** An `Activity` record such as `claude_chat_created` includes `id`, `created_at`, `type`, `organization_id`, and `organization_uuid`. Its `actor`, when of type `user_actor`, adds `email_address`, `user_id`, `ip_address`, and `user_agent`. A sample chat-creation event also carries `claude_chat_id` and `claude_project_id`.

4. **Cap combined throughput.** All Compliance API endpoints draw from one allowance of 600 requests per minute for each parent organization (the top of a Claude Enterprise tenant), or for each organization when a Claude Console organization stands alone. Local session endpoints consume only that allowance; remote session endpoints have a second budget as well.